No prompt, CLAUDE.md file or piece of context sent from Claude Code can alter what a Claude model has stored. Its knowledge of TypeScript, popular frameworks or idiomatic Go was encoded into its weights at training time, and those weights are read-only afterward. Running the model in this state, with training finished and the weights fixed, is what Lydia Hallie's "Choosing a Claude model and effort level in Claude Code" (July 7, 2026) defines as inference.